The hook development skill in the Plugin Developer Toolkit (plugin-dev) is one of the toolkit's 7 specialized skills for building Claude Code plugins. It covers hook event types, and the toolkit's claude.com marketplace listing names three of them: `PreToolUse`, `PostToolUse` and `Stop`. The skill also covers 6 other event types, which brings its coverage to nine hook event types in total.